To find out why a streamed Claude Messages API response was declined, read the event that comes just before `message_stop` closes the stream. That event is `message_delta`. On a refused stream it carries a `stop_reason` of `"refusal"`, and the two fields that describe the decline, `category` and `explanation`, sit inside its `stop_details` object.